**Unified Claude in Claude Desktop on 3P**

Unified Claude is a feature of Claude Desktop on third-party platforms (3P). It puts quick chats and longer agentic tasks together in a single **Claude** tab, so users have one place for both kinds of work. Code is not merged into that tab and stays separate. Current versions of Claude Desktop have Unified Claude on by default.